While an agent ports a legacy arcade game to a new engine, it reads file after file through a tool, and those stale reads fill the conversation. Its author wants them cleared and has borrowed the header value `compact-2026-01-12` from another project.

The fitting Claude API feature is context editing, which is in beta, but the borrowed flag is wrong for clearing tool uses. In the C# SDK, `compact-2026-01-12` belongs to `BetaCompact20260112Edit`. The edit that clears tool uses is `BetaClearToolUses20250919Edit`, and it needs `context-management-2025-06-27`. The request goes through `client.Beta.Messages.*` with types from `Anthropic.Models.Beta.Messages`:

```csharp
var response = await client.Beta.Messages.Create(new MessageCreateParams
{
    Model = "claude-opus-5-6",
    MaxTokens = 4096,
    Betas = ["context-management-2025-06-27"],
    ContextManagement = new BetaContextManagementConfig
    {
        Edits = [new BetaClearToolUses20250919Edit { Keep = new BetaToolUsesKeep(3) }]
    },
    Messages = [ new BetaUserMessageParam { Content = "Port the input handler." } ],
});
```

The `Keep` setting shown in the example is optional.